"Text to SQL with Claude" is a Claude Cookbook guide written by Mahesh Murag and published on September 23, 2024. It shows how to convert natural language queries into SQL using three techniques: RAG (Retrieval Augmented Generation), chain-of-thought prompting and self-improvement. Its code is in Python and sets the model to `claude-sonnet-5-5`. A reader who finishes it should understand how to implement and refine Text to SQL tasks with Claude and have a framework to apply to their own projects.